**I assumed cached tokens were already discounted, so the batch price wouldn't touch them. Right?**

That assumption undersells it. On the Claude API, batch processing halves the price of every token in a request, and prompt-cache reads and prompt-cache writes are included. The two savings stack: a request that reuses a cached prefix inside a batch pays the cache-read rate for those tokens and then gets 50% off that. The cache-read rate itself varies by model, so look up the price for the model you use. One caution for your estimates: when requests in a batch run concurrently, cache hits are best-effort, so some requests may miss the cache.